A courts administration office is hiring twenty clerks, and every purchased place for Claude is already handed out. Tomás, the tenant administrator, searches the portal for a way to raise the total. A colleague also asks whether a different level of access could be added to what they bought.

Both requests go to Anthropic. In Claude for government, the **Seats** page in the tenant admin portal divides a billing account's existing pool of seats among its organizations. To get more seats in a pool, or a new seat tier added to it, Tomás must **contact Anthropic**. Typing larger numbers does not get around the limit, since a save is rejected when the account's organizations would together hold more seats than the pool has for a tier. In the meantime, he can move unused seats between organizations on the same billing account.